**Q: I administer Claude Code's managed settings for our org, and the document no longer parses as JSON. I assume the valid parts still apply and only the broken line is dropped?**

That assumption is wrong for a parse failure. When Claude Code can't parse the managed settings document as a JSON object, every setting in it is out of effect. You'll see:

```
Managed settings document could not be parsed as a JSON object; none of its settings are in effect. Fix or remove it.
```

You have two ways forward: repair the document so that it parses as a JSON object, or remove it. Until it's repaired, nothing configured in that document is being applied.